Whenever stored UI state such as a list of expenses or tasks is created or changed, every client of the email agent demo (anthropics/claude-agent-sdk-demos) is meant to receive the whole state object over WebSocket. The demo's UI State and Components Specification, a design document that does not establish shipped behavior, has the server broadcast the state's ID in `stateId` and the complete object in `data`. The message that does this is named `ui_state_update`, shown here in TypeScript notation:

```typescript
{ type: 'ui_state_update', stateId: string, data: unknown }
```